A weather-data reseller's developer has a secrets vault full of credentials and no idea which one opens the signed record of Anthropic access events. The one to pick is the key that already reads the Activity Feed: a Compliance Access Key with the `read:compliance_activities` scope. The Access Transparency transparency log (beta, for eligible customers) uses that same key and scope. Put it in `x-api-key` and add the `anthropic-version` header:

```bash
curl --fail-with-body -sS \
  "https://api.anthropic.com/v1/compliance/transparency_log/checkpoint" \
  -H "x-api-key: $ANTHROPIC_COMPLIANCE_ACCESS_KEY" \
  -H "anthropic-version: 2026-10-21"
```

This call fetches the latest checkpoint, the log's signed summary. It succeeds only when the Compliance API is enabled for the organization. Until the first Access Transparency event is recorded after enablement, the log does not exist and the endpoint returns `404`.